**Live data in Claude Sheets**

Claude Sheets can't pull live data from connected apps into a sheet. The product is the spreadsheet built into Claude, in beta on Pro, Max, Ultra, Team, and Enterprise plans, and this is one of its current limitations. Data gets into a sheet by other means: importing a CSV file, importing from Google Sheets or Excel, pasting from Excel or Google Sheets, typing in cells, or giving Claude the numbers so that the sheet is built from them.